For months, a Ruby meal-kit support bot asked every beta message in its history for two optional settings and skipped the ones that answered `nil`. After an upgrade, the first customer turn in the list raises `NoMethodError`.

Ruby SDK v2, which uses Claude API version `2026-10-21`, splits `Anthropic::Beta::BetaMessageParam` into one class for each role. Of those classes, only `BetaSystemMessageParam` has `clear_at` and `output_config`. Earlier versions returned `nil` for both on a user or assistant message. In v2 the methods don't exist on those messages, so calling them raises the error.

Narrow the list to system messages before reading either value:

```ruby
system_messages = messages.grep(Anthropic::Beta::BetaSystemMessageParam)
system_messages.map(&:clear_at)
system_messages.map(&:output_config)
```